**Could someone show the slice, call and rebuild steps together for Claude keep-tail compaction in Python? And what if no summary comes back?**

Keep-tail compaction (beta) summarizes older turns and keeps the latest ones verbatim. With the Anthropic Python SDK, where `KEEP_TURNS` is the number of turns to keep and `SYSTEM` is your system prompt:

```python
split = -2 * KEEP_TURNS
older, recent = history[:split], history[split:]
summary = client.beta.messages.create(
    model="claude-opus-5-6",
    max_tokens=16000,
    system=SYSTEM,
    betas=["compact-2026-09-04"],
    messages=older,
    compaction={"type": "summarize"},
)
if summary.stop_reason == "compaction":
    history = [{"role": "assistant", "content": summary.content}, *recent]
```

Only `older` is sent for summarizing. The rebuild happens when `stop_reason` equals `"compaction"`, placing the summary as an `assistant` message ahead of `recent`. For any other stop reason, the `if` body is skipped and `history` remains as it was.